**The `page` query parameter**

`page` is an optional string query parameter of the Claude API's List Compliance Role Permissions endpoint. It accepts the pagination token that a previous response returned in its `next_page` field, and passing that token retrieves the next page of results. The token is opaque: clients should not parse it or interpret its contents, because the format may change without notice.

```
GET /v1/compliance/organizations/{org_uuid}/roles/{role_id}/permissions?page={next_page}
```

Here `{next_page}` stands for the token from the earlier response.